MakeBox for Etsy, a plugin for Etsy sellers in the Claude plugin marketplace on claude.com, asks for one step after installation: the user signs in to MakeBox once. In Codex, that sign-in is reached by opening Settings, then Plugins, then MCPs, then makebox, and choosing Authenticate.